**Why are there no member sign-ins in our Activity Feed? We're a linked Console org with Enterprise Frontier Safeguards. And what changes if the parent enables compliance later?**

Sign-ins by your members belong to the Claude Enterprise parent organization, as do group changes. For as long as the parent's Compliance API is off, those parent-owned activities aren't recorded, even though your own Claude Console organization's activity is.

Should the parent turn on the Compliance API, two things follow. Activity recording begins for every organization linked to it. A key for the parent organization also becomes able to read your organization's activities, and that access covers earlier ones, recorded before the parent enabled it.